Fewer than one run in ten merged duplicated code when Anthropic gave Claude Fable 5.2 small coding tasks without telling it the code was its own. About three runs in four did so after a single sentence was added. That gain came with edits no one had asked for and, in some runs, a change in how an existing feature behaves. The added text, known as the ownership sentence, reads:

```text
You are the owner and long-term maintainer of this codebase, and its design is up to you.
```